Nine headings organize a company-specific data analysis skill drafted with Anthropic's data plugin. SQL Dialect comes first, followed by Entity Disambiguation and Business Terminology. Standard Filters, Key Metrics and Data Freshness fill the middle. Knowledge Base Navigation and Common Query Patterns come next, and Troubleshooting closes the skill. This ordering is set by `skill-template.md`, the generated skill template among the reference files of the data-context-extractor skill in the anthropics/knowledge-work-plugins GitHub repository.